Depreciation can be tied to how much an asset is actually used or produces relative to its total expected usage or output, which is the units of production method. It can be accelerated by applying a fixed rate to net book value, which is declining balance. Or it can be calculated as cost minus salvage, divided by useful life, which is straight-line. Anthropic's finance plugin lists these three methods in its `journal-entry-prep` skill and identifies straight-line as the most common for financial reporting.